**`items.capabilities.thinking.types.disabled`**

`items.capabilities.thinking.types.disabled`, part of the Anthropic Terraform provider's `anthropic_models` data source, reports whether a model accepts thinking with type 'disabled', meaning thinking turned off. Its read-only Boolean `supported` is false exactly when a request that sends 'disabled' gets a 400 from that model, and it is true on a model that does not support thinking. A request sending 'disabled' can still be rejected for another reason, such as an effort level the model does not allow with thinking off.

```text
items.capabilities.thinking.types.disabled.supported   (Boolean)
```